**The `managed-agents-2026-04-01` header and `wag` credentials**

`managed-agents-2026-04-01` is the beta header required for workload authorization grants, which let an agent call an OAuth-protected MCP server as itself. The feature is in beta on every model, through Managed Agents on the Claude API, and organizations get it by request. This cURL request sends the header while creating a `wag` credential:

```bash
curl --fail-with-body -sS \
  https://api.anthropic.com/v1/vaults/vlt_011CZkZDLs7fYzm1hXNPeRjv/credentials \
  -H "Authorization: Bearer $(ant auth print-credentials --access-token)" \
  -H "anthropic-version: 2026-10-21" \
  -H "anthropic-beta: managed-agents-2026-04-01" \
  -H "content-type: application/json" \
  -d '{
    "display_name": "Tickets",
    "auth": {
      "type": "wag",
      "mcp_server_url": "https://mcp.example.com/mcp",
      "scope": "tickets:read"
    }
  }'
```